The customer-escalation skill in Anthropic's customer-support plugin ends its seven best practices with "Document everything." The reason it gives is that the escalation trail is valuable for two purposes, pattern detection and process improvement. The skill also asks that all updates after an escalation be documented in the ticket for an audit trail.